**Questions and Answers: the claude-md-improver Skill and Its Plugin**

*Which plugin contains claude-md-improver?*

The skill belongs to the CLAUDE.md Management Plugin, kept at `plugins/claude-md-management` in Anthropic's claude-plugins-official GitHub repository.

*What is that plugin for?*

It supplies tools to maintain and improve CLAUDE.md files, which act as project memory. In the words of its README, the tools "audit quality, capture session learnings, and keep project memory current." The claude-md-improver skill is the tool that performs the audits.

*Who wrote it?*

The plugin's listed author is Isabella He of Anthropic.

*How do I start the skill?*

Make a natural-language request. The README gives two sample phrasings:

```
"audit my CLAUDE.md files"
"check if my CLAUDE.md is up to date"
```

*What does an audit show?*

The README's example shows the improver presenting quality scores together with recommended updates.

*Is the skill also the tool for saving what I learned in a session?*

No. Capturing session learnings is the purpose of the plugin's other tool, the `/revise-claude-md` command. The skill is concerned with whether CLAUDE.md files match the current state of the codebase.